To cut storage use, an infrastructure lead switched new sessions to throwaway workspace storage and restarted the dispatcher. She worries that older sessions with persistent volumes will now be wiped.

On the direct path of `cma-dispatcher` (anthropics/anthropic-cli, `-claim-mode direct`), `-workspace-claim-size` sets the size of each session's `/workspace` claim, and `0` backs `/workspace` with an emptyDir that a suspend discards. The flag's current value does not decide how older Sandboxes are treated after a restart. The dispatcher reads from the stored Sandbox whether it has a workspace claim, because the flag may have been set to `0` after that Sandbox was created.

A Sandbox stored with a claim is kept even when no handoff of a work item was recorded on it. Its volume may already hold a turn's files whose record never landed.